Amara maintains services across several repositories and opens many small pull requests. In a few of those repositories, automated help never arrives until she asks, so she types `@claude steward` on each new pull request and sometimes forgets.

The help comes from PR Steward, the Claude Code agent that addresses review feedback and attempts to fix failing checks and merge conflicts on GitHub pull requests. In her quiet repositories, an Owner or Claude Ship admin set PR Steward to **Manual**.

The personal option that fits is **Act on its own**. With a connected GitHub account, Amara opens **PR Steward** in **Settings > Code** on claude.ai and selects it. PR Steward then starts on each eligible pull request that she opens, including those in repositories that an Owner or Claude Ship admin set to **Manual**. The option covers eligible pull requests only.